**Lecture notes: three questions to ask about any Claude API limit**

Anthropic bounds each organization's use of the Claude API for two reasons: to mitigate misuse and to manage capacity. The design goal is to block abuse while disturbing common customer usage patterns as little as possible. Any particular limit can be understood by asking what it measures, whom it covers and how it recovers.

**What does it measure?** Either dollars or requests. A *spend limit* is the maximum cost that an organization can incur for API usage in a month. A *rate limit* is the maximum number of API requests that it can make over a defined period of time.

**Whom does it cover?** The service-configured limits are enforced on the organization as a whole. A company with a staging workspace and a production workspace is therefore measured as one organization. If it wants control per workspace, it can set user-configurable limits on those workspaces.

**How does it recover?** Rate limiting uses the token bucket algorithm. Capacity flows back continuously until it reaches the maximum, and no fixed moment resets the count. A limit can also bite over a shorter interval than its name suggests: 60 requests per minute (RPM) might be enforced as 1 request per second. A script that fires 30 calls at once and then idles can receive rate limit errors even though its total for the minute is half of 60. The monthly spend cap of a usage tier recovers on a calendar instead: once it is reached, usage pauses until 00:00 UTC on the first day of the next month unless a higher limit is requested sooner.